**I've seen `cache_control` inside content blocks in some Claude API examples and at the root of the request in others. Is one of them wrong?**

Neither is wrong; they are two ways of placing prompt cache breakpoints. Inside a content block, `cache_control` is an explicit marker that sets a breakpoint on that block. At the root of the request, it enables automatic caching, where the system puts a breakpoint on the last cacheable block and moves it forward as the conversation grows.

One request can carry both. Two combinations are documented to return a 400: explicit markers already filling all 4 breakpoint slots, and an explicit marker on the last block whose TTL differs from the top-level field's. Automatic caching also isn't offered on every model or platform, and the root-level field is rejected where it's absent.